The onboarding form for a brewery label-copy tool has a draft field asking each brewery which of its Claude workspaces the tool should run in. The designer assumes that paying for requests means hosting them.

Claude Platform OAuth (beta) separates the two. An access token from a `billing:attribution` connection authenticates as the app's own operator service account, in the app's default workspace. The API calls that workspace setting `connection_token_workspace_id`. The bill goes elsewhere: a request made with the token to `/v1/messages` or `/v1/chat/completions` is billed to that connection's customer, here the brewery. The form field can go. The token is also limited in reach. It works only on the endpoints listed for customer access tokens, and any other endpoint refuses it.